**Q: How soon after creation is a user profile usable on Claude Models on Google Cloud (Google managed)? I always thought it was instant.**

Don't count on instant. A newly created user profile can need a minute or more to reach Claude Models on Google Cloud (Google managed). The profile, which attributes requests to an end customer, is created in an organization on another platform, usually the Claude API.

Because the delay is "a minute or more," a fixed 60-second wait isn't guaranteed to cover it. Move the creation earlier instead: make the profile at the moment the end customer signs up, not just ahead of their first request. When they do send something, put the ID in the `anthropic-user-profile-id` header.